**`is_error: true` as the alternative to a crash**

`is_error: true` marks a `tool_result`, the block that returns a tool's outcome to Claude, as a failure report. Hand-written Claude API agents send it together with the error message whenever a tool raises, for example on a malformed date or an event refused for having too many attendees. The program keeps running. Claude (`claude-opus-5-6` in the example calendar agent) reads the message and can then retry with corrected input, ask the user for clarification, or explain the limitation.